**Wildcard hosts in a Claude Tag Google Cloud connection**

A wildcard entry in the allowed hosts of a Google Cloud connection, made through Claude Tag's **Federated agent access**, matches subdomains only. Take this entry:

```
*.googleapis.com
```

It covers every subdomain of `googleapis.com`, while the bare host `googleapis.com` falls outside it. This affects overlap within a bundle: if an existing Google Cloud connection lists the wildcard, the **Connect a Google Cloud identity** dialog won't connect a new identity to that bundle with one of those subdomains among its hosts.